**Clear authentication** is the option in Claude Code's `/mcp` menu that signs you out of a Model Context Protocol (MCP) server. Select the server in `/mcp`, then select the option. Claude Code deletes the tokens it stored for that server, and it also asks the authorization server to revoke them if that server supports revocation. If the service you signed in to lists the apps connected to your account, remove Claude Code from that list as well.